Priya builds a contract-filing product whose remote MCP server is a connector in Claude. She wants users to send PDFs from Claude to her storage, which in staging listens on port 8443 with a self-signed certificate.

The feature she needs is file transfers, which use the experimental MCP extension `io.modelcontextprotocol/files` (breaking changes are expected). Her server responds with a target, an object that says where Claude sends or gets one file. The staging address doesn't qualify. A target's URL must use `https` on port 443, with a host name that resolves to public IPv4 addresses and a certificate from a public certificate authority. The connection must use TLS 1.3, or TLS 1.2 with an ECDHE suite that uses AES-GCM or ChaCha20-Poly1305. Where she can, Priya should pick a host on a domain that she owns. Anthropic must also approve her file hosts.